# Expected-output reference: OpenSSL 3 checks for an MCP tunnel server certificate

Each entry gives a command and the result to look for before you deploy a server certificate that you issued for a Claude Enterprise MCP tunnel. Run them where you keep `ca.crt` (your certificate authority, or CA), `tls.crt` and `tls.key`.

**CA fingerprint**

```bash
openssl x509 -in ca.crt -noout -fingerprint -sha256 | cut -d= -f2 | tr -d : | tr A-F a-f
```

The output is the CA's SHA-256 fingerprint, and the same command is used when adding a CA. An Owner must find the value under **Certificates** on the tunnel's page, because the remaining commands compare only local files. Skip this lookup only if the CA was added earlier in the same task. Replace a revoked or expired CA. For a CA that was never added, send `ca.crt` (never the CA key, which stays secret) to an Owner or Primary Owner, who opens the tunnel from **Organization settings > Tunnels** (https://claude.ai/admin-settings/tunnels) and uses **Add certificate**. That CA must be dedicated to the tunnel and meet the CA certificate requirements.

**Trust**

```bash
openssl verify -CAfile ca.crt -no-CApath -no-CAstore -x509_strict -purpose sslserver \
  -auth_level 2 -verify_hostname docs.abc123.tunnel.anthropic.com tls.crt
```

Substitute one of your routes' hostnames. Expected: `tls.crt: OK`.

**Hostnames**

```bash
openssl x509 -in tls.crt -noout -ext subjectAltName
```

Expected: a `DNS:` entry for each route's hostname, or the wildcard for your tunnel domain.

**Key**

```bash
[ "$(openssl x509 -in tls.crt -noout -pubkey)" = "$(openssl pkey -in tls.key -pubout)" ] && echo "key matches"
```

Expected: `key matches`, without a passphrase prompt.

All three certificate results are required. If one is missing, compare both certificates with the certificate requirements and issue a server certificate that passes.